**On-call runbook: a Claude Managed Agents outcome stopped short**

Use this runbook when a nightly job built on Claude Managed Agents (beta) alerts on an outcome. An outcome is a task plus a rubric, sent with `user.define_outcome`; a separate grader scores each iteration and reports in a `span.outcome_evaluation_end` event.

**Step 1. Read `explanation` on the last `span.outcome_evaluation_end`.** That text is where the grader accounts for its verdict. Do not search the `span.outcome_evaluation_ongoing` heartbeats for reasons. They carry `outcome_id` and show that grading is under way, but the grader's reasoning is opaque while it runs.

**Step 2. Branch on `result`.**

- `max_iterations_reached`: grading is over, but the agent may still be working. It can make one final revision before the session goes `idle`, and no grader cycle follows that revision. Wait for `idle` before collecting anything, and remember that the last verdict describes the work as it stood before any such revision.
- `failed`: the rubric fundamentally does not fit the task. A typical cause is a `description` asking for one thing while the `rubric` demands something incompatible. The session goes `idle`. Put the two fields side by side and find the mismatch.
- `interrupted`: a `user.interrupt` arrived while the outcome was active. This result is emitted even when the grader had not yet started evaluating, so it says nothing on its own about the quality of the work.

**Step 3. If an interrupt was sent and no `interrupted` result appeared,** check whether the session was paused at its session budget. An interrupt sent in that state is accepted and ignored, and the outcome stays active.